Suppose a Claude Code settings file on Linux already formats files through a `PostToolUse` hook, and you now want desktop alerts as well. Keep what is there rather than swapping in a fresh object. The new event, `Notification`, goes alongside `PostToolUse` at the same level, because all event names live as keys within one `hooks` object.

```json
{
  "hooks": {
    "PostToolUse": [
      {
        "matcher": "Edit|Write",
        "hooks": [{ "type": "command", "command": "f=$(jq -r '.tool_input.file_path') && npx prettier --write --ignore-unknown \"$f\"" }]
      }
    ],
    "Notification": [
      {
        "matcher": "",
        "hooks": [{ "type": "command", "command": "notify-send 'Claude Code' 'Claude Code needs your attention'" }]
      }
    ]
  }
}
```